**If a memory's path changes, do I need a new ID?**

*I've been treating the path as the key for memories in my Claude API memory store, and I figured moving one gives it a fresh ID. Is that right?*

No. In the Claude API's beta memory stores, every memory has a unique `id` beginning with `mem_`, and it stays the same when the memory's path changes. A memory moved from `/projects/foo/notes.md` to `/archive/foo/notes.md` keeps its original `mem_...` value.

The `id` is also what you pass to retrieve, update or delete the memory, so it makes a better key in your own records than the path. Create a Memory (`POST /v1/memory_stores/{memory_store_id}/memories`) returns it in the response, and you can save it at that point.